The test suite for a home-brewing assistant has one stubborn failure. It asserts that every answer involves a page retrieval, yet "How does dry hopping work?" comes back with none, even though the web fetch tool is in the Messages API request to `claude-opus-5-6`.

The assertion is wrong. Web fetch, the server tool that retrieves full webpages and PDFs, is used when a request points at a specific page or document. Claude does not fetch for general-knowledge or open-ended questions that reference no particular page. "What are best practices for REST API design?" is answered directly, while "Summarize this article: `<url>`" triggers a fetch.

The developer splits the tests in two. Topic questions should expect a direct reply. Prompts such as "Summarize this yeast supplier's page: https://example.com/yeast" should expect a fetch.